Keycloak can accept ID-JAGs for MCP Enterprise-Managed Authorization, but the support is Experimental, which is the vendor's pre-release label. An ID-JAG (Identity Assertion JWT Authorization Grant) is the token that an enterprise identity provider issues and that an MCP client exchanges for an access token. Keycloak's accepting role has existed since version 26.7.0 and sits behind the `identity-assertion-jwt` feature flag. The Keycloak guide targets revision 01 of the IETF ID-JAG draft.